**Half a minute of parallel searches**

Before a demo, Fatima wants to know how the `search` tool on her Model Context Protocol (MCP) server copes with twenty simultaneous requests kept up for half a minute. Her current method is a shell loop that launches background jobs.

The MCP Inspector CLI does this in one command through its load testing flags:

```bash
mcp-inspector --cli <server> --method tools/call --tool-name search \
  --tool-arg query=mcp --load --load-concurrency 20 --load-duration 30
```

`--load` turns the single tool call into a load test. `--load-concurrency 20` allows at most 20 calls in flight at once. `--load-duration 30` stops starting new calls after 30 seconds, and calls already in flight still finish. `--tool-arg query=mcp` supplies the argument. The CLI connects to `<server>`, runs the test, reports a latency and error-rate summary and disconnects.